**When SDK-based compaction is useful**

SDK-based compaction is the Anthropic Python SDK feature, provided by `compaction_control`, that summarizes and clears conversation history once token usage exceeds a threshold. The Claude Cookbook recipe "Automatic context compaction" (November 24, 2025) names two situations in which it is useful in place of server-side compaction. The first is working with an older model. The second is wanting a different, cheaper model to do the summarization. For Opus 4.6, the recipe's recommendation is server-side compaction, which works without SDK-level configuration.